# Two ways forward after Claude Tag refuses your account

After Claude refuses to link your account in Slack because of an organization mismatch, decide which organization you want. To join the one the workspace is already paired with, leave any other Claude account by signing out at claude.ai, DM `@Claude`, choose **Connect Claude account**, and log in with an account from the paired organization. Bringing your own Claude organization into the workspace is a request for a Slack workspace admin. Both routes answer the Claude Tag message "This workspace is connected to a different Claude organization."